Enforcing a policy, validating an operation or automating work in response to events are the cases where a Claude Code plugin author works with hooks. The recommended type is the prompt-based hook, in which an LLM makes the decision, while command hooks serve deterministic validation. Both types, along with output formats and JSON schemas, input validation, security practices and portable paths through `${CLAUDE_PLUGIN_ROOT}`, are taught by the hook-development skill in Anthropic's plugin-dev toolkit.